Months ago, Ingrid agreed to let her conversations help improve Claude. She runs a small pottery studio, uses Claude Max for class descriptions and supplier emails, and has now changed her mind. Her first instinct is to close the account and start over, thinking the choice was permanent.

No such step is needed. Users of Claude Free, Pro and Max, including those who use Claude Code with those accounts, keep full control over their privacy and model improvement settings and can adjust them at any time. Model improvement is the option that lets chats and coding sessions be used to help improve Claude. Ingrid can go to her privacy settings at claude.ai/settings/data-privacy-controls and change it there, and she can change it again later if she wants. Anthropic's Privacy Center explains these settings and controls in more detail.